**Who can share a Claude project with colleagues?**

*Can I share a project with coworkers so we all work in it? I figured any paid plan and any project would do.*

Two conditions apply, and a paid plan alone isn't enough. Sharing a project with other members of your organization is limited to Team and Enterprise plans, and it works only for classic projects. A project on the new version of projects (beta) can't be shared with other members.

When both conditions are met, several people can work in the same classic project: contributing documents, creating chats, and collaborating in one project environment. For a workspace your teammates need to join, use a classic project.